An IT administrator at a game studio published a careful list of permitted commands, then noticed that one repository's settings file allowed far more. Claude Code normally adds entries from an engineer's own settings to a managed list, so the administrator's rules can be widened. One key in Claude Code managed settings (the settings deployed by MDM or the admin console) prevents this:

```json
{ "allowManagedPermissionRulesOnly": true }
```

With it set, managed settings become the only settings source of permission rules. Any allow, ask or deny rule in an engineer's settings or a project's settings is ignored, and so is the `--allowedTools` flag. The `--disallowedTools` flag keeps working, since it can only take permissions away. Because project-level deny rules are ignored too, the administrator should put any deny the studio relies on into the managed `permissions` block.